The suffixes `_upgraded` and `_restored` label two different extra databases in self-hosted Claude Managed Agents. After you restore a database backup, `_upgraded` still holds what clients wrote between the backup and the restore. When you only test a backup, you load it into a temporary `_restored` database and drop that database at the end of the test. Treat `_upgraded` with more care: deleting it is permanent, so keep it until you're sure that you don't need its records.